**Questions and Answers: The Lightfield Plugin for Claude and Its Tools**

*What is Lightfield?*

It is a customer relationship management system (CRM) that appears among the plugins in the Claude marketplace. Its tagline there reads "CRM that remembers everything and works for you."

*How many tools does the plugin provide, and what are they called?*

The Lightfield plugin provides five tools. The marketplace listing names them in this order:

1. `get_current_user`
2. `get_lightfield_api_details`
3. `read_from_lightfield`
4. `search_lightfield_api_docs`
5. `write_to_lightfield`

*Is there a separately named tool for each record type?*

No. None of the five tool names refers to a particular record type, although the plugin works with six of them: accounts, contacts, opportunities, notes, tasks and lists.

*Does the plugin only retrieve data, or can it also change it?*

It can do both. The listing says that users can search, create and update those six types of data, and the tool set contains `write_to_lightfield` as well as `read_from_lightfield`.

*How does a user tell the plugin what to do?*

Requests are made in natural language. The listing presents the plugin as a way to access and manage the CRM directly from Claude, with searching, creating and updating done "all through natural language."

*Which tool names mention the Lightfield API?*

Two of the five do: `get_lightfield_api_details` and `search_lightfield_api_docs`.